**Q: I expected a strongly typed arguments object when Claude requests a tool, since everything else in the C# SDK is typed. What does a beta tool-use block actually give me?**

You get a read-only dictionary. On a response from `client.Beta.Messages.Create`, narrow the block with `TryPickToolUse` first. The resulting `BetaToolUseBlock` exposes `Input` as an `IReadOnlyDictionary<string, JsonElement>`, with the argument names as keys and raw JSON elements as values. Reading an argument takes two steps: index by key, then call the `JsonElement` extractor that matches the value.

```csharp
if (block.TryPickToolUse(out BetaToolUseBlock? tu))
{
    int a = tu.Input["a"].GetInt32();
    string s = tu.Input["name"].GetString()!;
}
```

Here `block` is a `BetaContentBlock` from the response's `Content`. `GetInt32()` handles the integer argument, and `GetString()!` handles the string argument.